**Q: Python SDK, Claude Managed Agents. How do I put a file into a memory store myself?**

Call `client.beta.memory_stores.memories.create` with the store's ID, a `path` and the `content`. Here `client` is an `Anthropic()` client and `store` is a memory store you created earlier:

```python
seeded = client.beta.memory_stores.memories.create(
    store.id,
    path="/purchase-history.md",
    content="## Recent purchases\n- Canvas tote, olive, $89 (Jan 2026)\n",
)
print(f"Seeded {seeded.path}")
```

The returned object exposes `.path`, so this prints `Seeded /purchase-history.md`. The store must still exist, so run the call before any cleanup code deletes it. Memory stores are in public beta and need a recent SDK release, such as `anthropic>=0.91.0`. The Python SDK adds the required `anthropic-beta` header automatically for methods under `client.beta`.